Four questions get answered and forty get ignored: that is the reasoning behind limiting how much a business owner is asked about uncertain vendor bills. When Claude gathers the bills whose account coding needs a human decision, it is told to make the resulting list brief and each item specific. The instruction applies to the "needs your call" list described in the coding rules of the ap-processor skill, in Anthropic's small-business plugin.